Daniel administers developer tools for his company. Engineers have asked to start publishing web pages from their coding sessions, and before answering he wants to know what he can control: whether the feature is on, who may use it, how long pages are kept, and how he can see what exists.

For Claude Code artifacts, the live web pages built from a session's full context, Anthropic listed these admin controls on June 18, 2026. Admins manage access with an organization toggle and with role-based scoping, which ties access to roles. They set retention policies for the artifacts. They get visibility through the Compliance API. These controls sit alongside a default that needs no setup from Daniel: every artifact is private to its author by default. Artifacts were in beta for Team and Enterprise organizations.